The cold-start-interview skill of the ip-legal plugin, from Anthropic's claude-for-legal repository, writes the user's practice mix (the IP areas they work in) into the practice profile. It goes in `## IP practice profile` under `Practice area mix:`. A practice that picks "Patents (prosecution)" and no other area receives a patent-prosecution profile with an explicit "N/A" on the other areas. The skill rules out giving such a practice a generic profile with placeholders throughout.